**I set up pre-assigned breakout rooms when creating a Zoom meeting through the REST API. I'm guessing someone still has to open them by hand. Is that so?**

Yes. Pre-assigned rooms are breakout rooms defined in advance, with names and participants, in the `settings.breakout_room` part of a `POST /v2/users/{userId}/meetings` request. The Zoom plugin's breakout rooms reference (partner-built, in anthropics/knowledge-work-plugins) flags the limitation as critical: "There is NO API to auto-open pre-assigned breakout rooms." The rooms don't open by themselves, and the host must open them manually when the meeting starts.